**Uniform Support, One Qualified Status: A Textbook View of Fine-Grained Tool Streaming**

Two separate questions describe the availability of a Claude Platform feature: where it can be called, and which data handling statuses it holds. For fine-grained tool streaming, which passes a tool's input to the client as Claude writes it and skips server-side buffering and JSON validation, the first answer is uniform and the second has one qualification.

Seven platforms provide the feature through the Messages API. Grouped by provider, they are:

| Group | Platforms | Messages API status |
| --- | --- | --- |
| Claude API | Claude API | Available, all models |
| AWS | Amazon Bedrock; Amazon Bedrock (bedrock-runtime); Claude Platform on AWS | Available, all models |
| Google Cloud | Claude Models on Google Cloud (Anthropic managed); Claude Models on Google Cloud (Google managed) | Available, all models |
| Microsoft | Microsoft Foundry | Available, all models |

The last column never changes, so the choice of platform neither adds nor removes support. One developer on Microsoft Foundry and another on the Claude API can each stream a Messages API request, set `eager_input_streaming` to `true` on a user-defined tool, and get the feature on all models.

Data handling is where a condition appears. The HIPAA status is simply Eligible. The zero data retention status is also Eligible, but it comes with restrictions that apply to the group of models called Covered Models.

Broad availability does not change the feature's central warning. The API streams the input unvalidated, so a client might receive partial or invalid JSON, and a response ending with the `max_tokens` stop reason can truncate a parameter. Clients accumulate the `partial_json` fragments, parse them when the block closes, and guard that parse against failure.